Fullstory is a connector listed on the Claude marketplace under the tagline "Product analytics with receipts." It gives Claude access to a user's Fullstory behavioral data, meaning the record of what people did in a product. Claude can use that data to build segments, compute metrics and analyze conversions, and it can then pull the real sessions that back up those numbers.